**Q: I picked "All domains" in my settings, so Claude Science code in the virtual machine on my computer should reach any site, right? It still can't pull from the data portal I use in my chat.**

That option does less in a chat than its name suggests. In a chat, both **Any website** and **All domains** let the Claude Science virtual machine reach package sites only. In a Cowork task, the same options open other sites too.

For a chat, list the specific sites you need instead. Add your data portal in **Settings > Capabilities**, or have an Owner add it in **Organization settings > Capabilities** on Team and Enterprise plans, and then start a new chat. Adding sites requires Claude desktop app version 19.9903.1 or later.